Tool calls that wait for Claude Desktop are the calls in an SSH remote session that need an answer from the app, even though the Claude Code engine runs on the host. During a disconnect they wait or fail. They include tools that `builtinToolPolicy` sets to `ask` by bare name, tools from MCP servers that run on the device, and file reads, searches, and edits when `allowedWorkspaceFolders` is set, unless the engine checks the path itself. If a task depends on such calls, the user should keep the device awake and connected.